A longtime donor hears that a food bank employs software engineers and uses AI, and he asks whether the organization has drifted from feeding people. Nick Davis, Chief Innovation Officer at Mid-Ohio Food Collective, gave his view of software's role in Anthropic's case study of the organization. "Hunger is an income and root cause problem, and software is how we get at the problem one household at a time," he said. "Claude did not change what we believe. It changed how fast we can act on it." The case study explains the reasoning: a pantry visit is usually a symptom of something else, and food alone does not fix it, so the Food Collective connects households to housing, health and benefits support. On speed, it reports new features reaching production in 24 to 36 hours, down from two to three months.